**When should the setup token be cleaned up after regenerating an MCP tunnel CA?**

After the tool-call test passes, and not sooner. When you replace a certificate authority (CA) that the setup component created for a Claude Enterprise MCP tunnel, an Owner issues a setup token so that setup can run. Hold on to it through the final test.

Once the test succeeds, have an Owner go to **Setup tokens** on the tunnel's page and revoke every setup token you obtained for this replacement. If you asked for several, that covers all of them, except any that are already revoked. Helm installs have one further task: delete any `tunnel-setup` Secret, which is where the token was stored in the cluster.